**Would a bare-bones agent get a different HIPAA status?**

*Curious how granular this is. If my Claude Managed Agents agent has only a name and a model, with no tools, MCP servers or skills attached, does it land in some HIPAA-eligible tier?*

No such tier exists. Claude Managed Agents, which is in beta, has the HIPAA status "Not eligible", and that status covers all of its sub-features. Agent configurations, the reusable and versioned definitions that bundle a model, system prompt, tools, MCP servers and skills, are included. Leaving the optional fields empty doesn't change anything, because even a minimal agent is still part of Managed Agents. A workload that requires HIPAA eligibility can't obtain it from this feature.